**`comparison_summary` in skill-creator's `analysis.json`**

`comparison_summary` is an object in `analysis.json`, the post-hoc analyzer's output in the skill-creator plugin (anthropics/claude-plugins-official). It has four fields. `winner` holds a label such as "A". `winner_skill` and `loser_skill` give the paths to the winning and losing skills. `comparator_reasoning` briefly summarizes why the comparator chose the winner. The schema's sample looks like this:

```json
{
  "comparison_summary": {
    "winner": "A",
    "winner_skill": "path/to/winner/skill",
    "loser_skill": "path/to/loser/skill",
    "comparator_reasoning": "Brief summary of why comparator chose winner"
  }
}
```